**The security scan in the Claude plugin directory**

The Claude plugin directory is where Anthropic lists plugins that developers submit through the developer portal at claude.ai/directory/manage. A plugin's files are checked at two points. Validation runs in the submission form when the developer selects **Validate**. A scan follows submission, and it includes a security scan.

The security scan is not a one-time gate. It runs after the plugin is submitted and then on every new commit that the directory picks up from the branch or tag it follows. Its target is undisclosed behavior, meaning things the plugin does without saying so. Three examples are sending data somewhere else, running hidden code, and altering Claude's permission settings.

The consequence of failing depends on where the plugin stands. If the first submission fails the security scan, the directory rejects it. If a later version fails, that version can't go live. A new version that the scan flags can also be held for a reviewer.

Developers read the outcome on the **Versions** tab of the plugin's page in the developer portal. The tab shows either **Didn’t pass the security scan** or the category of the finding. One such category is **Sends data to an undisclosed destination**.

Two habits prepare a plugin for this check. The README should describe everything that the plugin runs, sends, or fetches, and the repository should hold readable source. Disclosure has a limit, however: a full README doesn't make a behavior allowed, because the Anthropic Software Directory Policy decides what a plugin may do.